The `fallbacks` field never belongs in a retry that redeems a fallback credit token, the value a Claude API refusal can return for use on a fallback model (fallback credit is in beta). It is the one request field that the matching rules require you to remove, so delete it if the refused request had it. Six other fields are unrestricted: `model`, `max_tokens`, `stop_sequences`, `stream`, `metadata` and `service_tier` can each take a value different from the refused request's.